**`workspace_ids`, `applies_to_all_workspaces` and service account membership**

When a Claude API federation rule is enabled via `workspace_ids` or `applies_to_all_workspaces`, a membership requirement applies. The rule's target service account must be a member of the workspace to which the minted OAuth token is scoped. The service account is implicitly a member of the default workspace. Rules that carry only the legacy `workspace_id` binding do not enforce this requirement.